The `event_start` payload in Claude Managed Agents event deltas (beta) holds a nested `event` object with two fields. `event.type` gives the type of the upcoming event, and `event.id` gives its identifier. A stream that opted in to previews emits this payload when a previewed event starts:

```json
{
  "type": "event_start",
  "event": {
    "type": "agent.message",
    "id": "sevt_01abc..."
  }
}
```

Here the announced event is an `agent.message`, which carries the agent's response text.